**Q: If I edit a spend cap in Claude for Government partway through a window, does the change wait for the next window?**

There is no wait. Changes to Claude for Government spend caps, the per-organization limits on spending from a billing account over 5 hours or 7 days, take effect immediately.

Raising or clearing a cap admits the organization's next request, which lets a tenant administrator unblock an organization right away. Lowering a cap needs more care. If the new amount is below what the organization has already used in the current window, its next request is refused, and the refusal holds until the window resets. An organization that has spent $80 in the current 5-hour window, for example, is refused once you save a $60 **5-hour cap**.